**Worked example: a purchase request process under the process-optimization skill**

This hypothetical case applies the instructions of the `process-optimization` skill, which is part of Anthropic's Operations plugin. A team's purchase requests go from the requester to a manager, then to finance for a budget check, then to a buyer who checks the supplier's availability. A coordinator retypes each request into a spreadsheet along the way.

*Mapping.* In the step called Map Current State, the skill directs Claude to write down each step, decision point and handoff, along with who does what and the duration of each step. Manual steps, approvals and waiting times are to be noted too. Here the map would record the manager's approval, the time a request sits before finance sees it, and the retyping as a manual step.

*Handoffs.* A handoff is the passing of work from one party to another, and this process has several. The skill treats handoffs as waste on the reasoning that each one is a potential point of failure or delay.

*Redesign.* Design Future State gives Claude five instructions: eliminate unnecessary steps, automate where possible, reduce handoffs, parallelize independent steps, and add checkpoints (not gates). In this case the retyping is a candidate for automation or removal. If the budget check and the supplier check are independent, they could run in parallel.

*Measurement.* The skill names four metrics for the result. They are time saved per cycle, error rate reduction, cost savings, and employee satisfaction improvement. For this team, one cycle is one purchase request from submission to order.